Suppose someone learned the external ID for a customer's roles: would that alone let them in? A developer at an insurance-quote comparison site needs a precise reply for a partner that hosts its own Amazon S3 bucket.

It would not. Under Enterprise Frontier Safeguards (EFS) on Claude Platform, the Terraform setup file gives the transcripts and review roles a trust policy in which `sts:AssumeRole` needs all of the following:

- a principal from Anthropic's AWS account;
- `aws:PrincipalOrgID` equal to Anthropic's AWS organization;
- the matching `sts:ExternalId`;
- an `sts:SourceIdentity` allowed for that role;
- an ARN fitting the role's caller pattern;
- a caller that is not a role under a path.

`sts:SetSourceIdentity` keeps every condition but the external ID. The partner may study the published, review-only copy, yet runs only the file from the **Connect storage** dialog box.